Owen runs the platform team's LLM gateway, which serves models under in-house names such as `team-coder-prod`. Inspecting traffic from Claude Code, he sees that the effort level developers chose never appears in the requests.

Claude Code doesn't recognize the custom model ID as effort-capable. Setting `CLAUDE_CODE_ALWAYS_ENABLE_EFFORT` to `1` makes it send the effort parameter with every request anyway, which suits LLM gateways and third-party providers that use custom identifiers.

```json
{
  "env": {
    "CLAUDE_CODE_ALWAYS_ENABLE_EFFORT": "1"
  }
}
```

An exclusion remains in place. Models that reject the effort parameter at the API, including Claude Opus 4.1, Claude Sonnet 4.5, Claude Haiku 4.5, and earlier models, still don't receive it, so those requests do not fail.